Ingrid supports forty developers and is writing an inventory script that records where each machine gets its Claude Code plugins and which sources are pinned to a version.

She runs the following, which prints an array with one object per marketplace, the places plugins are installed from:

```bash
claude plugin marketplace list --json
```

Each of these fields is a string:

* `name`: the marketplace's name
* `source`: `github`, `git`, `url`, `directory`, `file`, or `claudeai`
* `installLocation`: where Claude Code cached it
* `repo`: `owner/repo`, for `github` only
* `url`: the clone or fetch URL, for `git` and `url` only
* `path`: the local path, for `directory` and `file` only
* `ref`: the pinned branch, tag, or commit SHA, for `github` and `git` only when pinned

Her script reads `source` first, and it allows for claude.ai marketplaces, which have no `installLocation`.